Three hours into reworking an API, Hannah's Claude Code conversation is full of dead ends. She can't throw it all away, because the endpoint decisions and the commands for running tests still matter. She has been copying those into a notes file by hand.

The `/compact` command summarizes the conversation, and it accepts a focus that tells Claude what to retain:

```
/compact keep the API changes and the test commands
```

Hannah should know that compacting has its own price. On a long session, `/compact` is itself a big request, since it reads the whole conversation in order to summarize it. The cost is greater still once the prompt cache has expired, because re-reading old context is discounted only while that cache is warm and is full price afterward.